When instructions have to change in the middle of a long-running session on Claude Opus 4.8, the new instructions can be delivered while prompt cache hits are preserved. To do this, add a message with `role: "system"` to the Messages API `messages` array, following a user turn and respecting the placement rules. The feature is called mid-conversation system messages, and a request uses it without any beta header.